# Questions about `inference_data_privacy` for zero data retention organizations

These answers concern the `inference_data_privacy` parameter of Update Workspace (`POST /v1/organizations/workspaces/{workspace_id}`) in the Claude API's beta organization API. The parameter works only with `efs-2026-10-01` in the `anthropic-beta` header.

**What does `safeguards_storage` control?**
It picks the destination for data that Anthropic's safeguards systems retain for the Workspace, once the change takes effect. With `external`, the data goes to the External Storage identified by `external_storage_id`. With `internal`, it goes to Anthropic's storage, or to the cloud provider's storage on that provider's platform.

**Does choosing `external` affect retention?**
Yes. For an organization with zero data retention, changing to `external` turns retention on. If the existing Workspace can't change to `external`, the route is a new Workspace created with that storage.

**How is retention turned off again?**
Set `safeguards_storage` to `none`. Doing so also detaches the External Storage attached to this field.

**Can the API switch the Workspace to `internal`?**
Organizations with zero data retention must use the Console for that change.

**Is an Admin API key enough?**
Only for one narrow case: setting `safeguards_storage` to `none` while the organization is on zero data retention, provided no storage is detached by the change. Everything else in `inference_data_privacy` calls for an OAuth token or an API key belonging to a user or a service account.

**Can Anthropic's human review be switched off in the same parameter?**
The `human_review` member has a `type` of `"enabled"` or `"disabled"`, which sets whether review applies to the Workspace from that point on. Anthropic has to approve `disabled`.